Quotes produced by a solar installer's estimating assistant keep omitting a surcharge for steep roofs. The developer checks and finds the rule near the bottom of `pricing-rules.md`. That file is mentioned only in `estimating.md`, which is itself linked from the main instructions.

This setup is an Agent Skill, a directory where `SKILL.md` points Claude to further files, and it has hit the pitfall of deeply nested references. When a file is referenced from another referenced file, Claude might read only part of it. It might preview the content with a command such as:

```bash
head -100
```

instead of reading the entire file, and the result is incomplete information. A rule far down in `pricing-rules.md` can therefore be missed. The fix is to link `pricing-rules.md` directly from `SKILL.md`, keeping references one level deep so that Claude reads complete files when it needs them.